**Q: Can I tell from the Admin API when somebody began a Claude Academy course, or dropped out of one?**

Each Claude Academy enrollment record returned by the Admin API's read-only endpoint, `GET /v1/organizations/academy/enrollments`, shows when that record last changed. Anthropic says this can tell you when a person started a course or withdrew from it. The value marks the most recent change to the record, so read it together with the enrollment's status to understand what happened. Completion dates are returned as well. The endpoint is available to eligible Claude Enterprise organizations and covers current members in courses that count toward the organization.